A platform engineer routes her company's Claude Code traffic through the apps gateway, with a proxy behind it. Finance asks how much each person is spending, and her proxy has no way to tell users apart.

Claude Code 2.1.233 added an apps gateway setting for this, `forward_user_identity`. It applies to Anthropic upstreams and sends the signed-in user's identity as headers, so a proxy behind the gateway can attribute spend per user. The setting is opt-in, so she has to turn it on.

That release also improved how the gateway forwards errors. 400/413 errors from Vertex, Foundry and Claude Platform on AWS upstreams now carry the upstream's own message, which fixed a bug with auto-compact on the apps gateway.